**I've just been asked to help run Claude for Government at my agency. How is the whole thing structured?**

A Claude for Government deployment is a hierarchy with three levels: the tenant, organizations, and users. At the top is the tenant, which represents your agency's overall deployment. Below it are organizations, each a group of users who share a pool of seats and a set of policies. At the bottom are the users themselves, and each user belongs to no more than one organization at a time. An agency can run as a single organization or create one for each bureau, office, or program.